**Getting tool output into agent traces**

*Can Claude Agent SDK telemetry show what a tool returned, like Bash output? And will big outputs come through whole?*

Setting `OTEL_LOG_TOOL_CONTENT=1` adds a `tool.output` span event on the `claude_code.tool` span, which wraps each tool invocation. That event can contain file contents, Bash output, and results from MCP tools, WebFetch, and WebSearch. Large outputs get cut: each attribute is truncated at 60 KB by default, a limit you can change with `CLAUDE_CODE_OTEL_CONTENT_MAX_LENGTH`.

Tracing, which is in beta, must be enabled for this to work. Tool content carried in span attributes is controlled by separate gates, not by this variable. Leave it unset unless your observability pipeline is approved to store the data your agent handles.